Fatima, a help desk technician at a regional bank, has a user whose Claude Desktop login keeps failing. The device console says that the list of permitted organizations was deployed, but she can't tell what the app on that computer actually picked up. She has been comparing registry entries by eye.

Claude Desktop can report it directly. The list lives in `forceLoginOrgUUID`, a policy key for Team or Enterprise plan administrators that makes login fail when the account belongs to no listed organization. To check the value that the app read, Fatima goes to Help > Troubleshooting > Generate Diagnostic Report in Claude Desktop. The app reads this key at launch, so if the value changed recently, she quits and reopens Claude Desktop first and then generates the report.